**Request succeeded, thinking requested, nothing came back but the answer**

*Is this a bug? Extended thinking is switched on with a valid `budget_tokens`, the Claude API raised no error, and yet the response contains no thinking block.*

That pattern points to the assistant turn you sent. When the turn in progress doesn't begin with a thinking block, the API serves the request with thinking off and reports no error about it.

Inspect the outgoing messages and see what comes first in the current assistant turn. The fix is to send that turn back whole, with its thinking block at the start. Two known causes are code that drops the thinking block during a tool loop and a request that ends with a prefill.